**How does Anthropic's server get into Microsoft Graph as me, and does it hang on to my tokens?**

With the remote Microsoft 365 connector for Claude Desktop on 3P, two tokens are involved in each request. Claude Desktop sends its delegated access token, the one that lets it act as you, to Anthropic's connector service. The service exchanges that token on-behalf-of you for a short-lived Microsoft Graph token and makes the Graph call.

Neither the desktop's access token nor the Graph token is persisted server-side beyond the request, and the desktop supplies its token again on every request. The data returned does pass through Anthropic's infrastructure, based in the United States, and what Claude reads becomes part of the conversation that goes to your inference provider.